**What the 1M-token window of Sonnet 4.6 and Opus 4.6 changes**

Sonnet 4.6 and Opus 4.6 provide a 1M-token context window. For agents on the Claude API, that headroom is useful: more verbatim detail can stay in context, and lossy operations such as compaction (summarizing earlier turns) can be spaced further apart. The larger window does not slow accumulation, though. The working set, meaning what the window currently holds, fills with stale tool results just as fast as on a 200K model. The difference lies in where the hard limit sits.